The facts most worth remembering about a commerce customer are often the most regulated, and jurisdictions apply different rules. A team running agent memory should therefore pass every save through a validator enforcing the permitted memory types, since the prompt alone is not enough. Users need to view, correct and delete stored facts, and deletion should connect to account-deletion and data-request flows. A retention period keeps facts fresh, and a per-deployment switch lets regions unable to meet these obligations operate without memory. These four practices make up the data-handling approach in Anthropic's September 2, 2026 commerce agents guide.